Hiro runs developer tooling at a games studio and wonders how much of his team's Claude Code token use involves the cache and how much is ordinary input and output. A single total per person cannot answer that. The Claude API's Claude Code Usage Report (`GET /v1/organizations/usage_report/claude_code`, returning `BetaClaudeCodeUsageReport`) splits the usage for him. Each entry in a record's `model_breakdown` array covers one model and includes a `tokens` object with four counts:

```json
"tokens": {
  "cache_creation": 890,
  "cache_read": 3420,
  "input": 23100,
  "output": 5680
}
```

These sample figures belong to a `claude-sonnet-5-5` entry. `cache_creation` and `cache_read` count the cache creation tokens and cache read tokens that the model consumed. `input` counts the input tokens consumed, and `output` counts the tokens the model generated. Hiro charts the four values as separate series for each model.